What one company spends, or expects to spend, to procure, develop or manufacture a product is not something to bring up in a Model Context Protocol meeting, conference call or other project forum. Neither is that company's share of the market, whether for a single product or across all of them. The MCP Antitrust Policy prohibits exchanging this information and prohibits appearing to do so.